A lone developer at a warehouse business has one free afternoon and an in-house inventory tool. He asks whether linking it to an AI assistant is an afternoon's job or a month's, and whether he must write the sign-in and hosting pieces himself.

When Anthropic announced Claude's Integrations on May 1, 2025, it said that developers can create their own in as little as 30 minutes. Integrations let Claude work with remote servers that use the Model Context Protocol (MCP), an open standard connecting AI apps to tools and data. Anthropic named two routes. One is its own documentation. The other is a solution like Cloudflare, which provides built-in OAuth authentication, transport handling and integrated deployment. The 30-minute figure is Anthropic's claim, and "as little as" marks it as the short end.